`clinical-trial-protocol-skill` is the ZIP file that brings the Clinical Trial Protocol Draft Generation skill into Claude.ai. Organization owners on Team and Enterprise plans and individual Claude users all begin by downloading it. They then review the sample skill thoroughly, adjust it to fit their workflows, and upload the ZIP file as a skill. Owners upload it in their organization's skills and plugins, while individuals upload it from skills in Claude.